`SDKERR_FAIL_ASSIGN_USER_PRIVILEGE` is global error code 19 of the Zoom Windows Meeting SDK, and it means that a user cannot be assigned the new privilege. Three other codes in the Zoom plugin's troubleshooting guide describe something unsupported or switched off. `SDKERR_MEETING_DONT_SUPPORT_FEATURE` (20) says that the current meeting does not support the requested feature. `SDKERR_SETTING_OS_DONT_SUPPORT` (25) says that the current OS doesn't support the setting. `SDKERR_EMAIL_LOGIN_IS_DISABLED` (26) says that email login is disabled.